A bike-sharing company regenerated its GitHub token this morning, while an agent was still midway through a multi-hour test rewrite. The developer's plan was to throw away the session and start again with the new value.

That isn't necessary in Claude Managed Agents. The `authorization_token` on a mounted `github_repository` resource can be rotated while the session runs. The update call takes the resource's ID, the session ID and the new token. In the TypeScript SDK:

```ts
await client.beta.sessions.resources.update(resourceId, {
  session_id: session.id,
  authorization_token: process.env.GITHUB_TOKEN,
});
```

The resource `id` comes back when the session is created; if it wasn't saved, `resources.list()` returns it too. This call swaps the token only. The repositories themselves stay attached for the session's lifetime, so mounting a different repo still requires a new session.